To catch more sophisticated injection techniques, an organization can screen data before handing it to an AI agent. The screening matches inputs against known injection patterns, filters out encoded payloads, and blocks inputs carrying suspicious instruction patterns. Anthropic's guide "Zero Trust for AI agents" calls this capability "Content filtering with known attack pattern detection" and places it at Enterprise, the middle of its three tiers for input sanitization.